Assuming that API keys are blocked from sensitive Admin API requests, such as inviting someone or removing a member, can be wrong for a given Claude Console organization. To avoid breaking scripts that were already running, Anthropic enabled an exception in some organizations. An admin should visit the Console's Security page and check whether **Allow API keys to perform sensitive actions** is switched on.